# The `integrate_cross_system` Pipeline

Single-cell datasets made with different technologies carry system effects, meaning variation due to technology, study or lab. The sysVI batch-correction reference of the scvi-tools skill, part of the bio-research plugin in anthropics/knowledge-work-plugins, puts a full integration workflow into one function, `integrate_cross_system`. Its input is a dictionary of `{system_name: AnnData}`, and it returns the integrated AnnData together with the trained model.

```python
def integrate_cross_system(
    adatas: dict,
    system_key: str = "system",
    batch_key: str = "batch",
    cell_type_key: str = "cell_type",
    n_top_genes: int = 4000,
    n_latent: int = 30
):
```

Preparation comes first. Each dataset is labeled with its system name, the datasets are joined with `sc.concat`, and only genes present in every dataset are kept. Counts are copied to `adata.layers["counts"]`. Highly variable genes (HVGs) are then chosen with `flavor="seurat_v3"`, `batch_key=system_key` and `layer="counts"`.

Although the reference is about sysVI, the model that this function trains is `scvi.model.SCVI`, not a SysVI class. The system enters as a categorical covariate. The within-system batch column is used only when it exists in `adata.obs`, and `None` is passed otherwise.

```python
scvi.model.SCVI.setup_anndata(
    adata,
    layer="counts",
    batch_key=batch_key if batch_key in adata.obs else None,
    categorical_covariate_keys=[system_key]
)

model = scvi.model.SCVI(adata, n_latent=n_latent, n_layers=2)
model.train(max_epochs=300, early_stopping=True)
```

The final stage saves the latent representation and builds the neighbor graph, UMAP layout and Leiden clusters from it:

```python
adata.obsm["X_integrated"] = model.get_latent_representation()
sc.pp.neighbors(adata, use_rep="X_integrated")
sc.tl.umap(adata)
sc.tl.leiden(adata)
```